A data engineer on the Pro plan returns after a break to a Claude Code session she began in early December 2026 on Claude Sonnet 4.6. She figures the session was upgraded for her when that model was removed from the list.

It may not have been. Sonnet 4.6 left the Claude Code model list on the Pro, Max, and Ultra plans as of December 17, 2026, but sessions started on it may not have switched models automatically. To move the session herself, she types this command in it:

```
/model
```

From the menu that appears, she chooses Claude Sonnet 5.5, the replacement Anthropic recommends. The new model applies to the session immediately.